**The SHA-256 key in the orchestration mode journal**

The SHA-256 key identifies a saved result by the content of its prompt. Anthropic's Python orchestration mode example for the Claude API computes it before dispatching a subagent (a worker for one subtask) and checks a local JSON file, called the journal, for a match.

```python
key = hashlib.sha256(prompt.encode()).hexdigest()
cached = _load_journal().get(key)
if cached is not None:
    print(f"[journal] cache hit for {key[:12]}", file=sys.stderr)
    return cached
result = compute()
```

Restarting dozens of subagents is expensive, so this lookup lets a rerun recompute only the subtasks that never completed.